A hobbyist points Claude Code at a slow local model on his home server. On large prompts the reply starts, goes quiet for several minutes, and gets cut off before the next piece arrives.

One limit that causes this is Claude Code's body idle timeout, which aborts a streaming model response after 5 minutes with no bytes arriving. `API_FORCE_IDLE_TIMEOUT` overrides it. A value of `0` turns the timeout off, which suits a slow gateway or local model that pauses longer than 5 minutes between chunks. A value of `1` keeps it on for every provider.

```bash
export API_FORCE_IDLE_TIMEOUT="0"
claude
```

Setting `0` does not guarantee unlimited waiting. Claude Code's stream watchdogs run independently of this timeout, and they abort a long silent pause even when the variable is `0`.